In a genealogy app, a Claude API agent sometimes chases one parish record after another and never reports a family tree. The developer adds a counter that ends the loop after a fixed number of calls, and now those users get nothing back. A cap on calls per task is a crude stop: application code enforces it and the model can't see it. It should be paired with a last-call message. On the turn before the cap, the application tells the model that its next call is its last, so it answers rather than being cut off. The cap belongs above what healthy tasks need. Before adding the message, check how the target model treats such text, because some models read harness text inside or straight after a tool result as a possible prompt injection.